A market research firm wants Claude to read widely across the web, and a developer's first attempt at a host list of `*.com` and `localhost` is refused. The Claude Tag API (beta, Claude Enterprise organizations only) restricts the hosts in a domain entry, a Bundle's allow or block rule. It refuses a wildcard over a top-level domain, which rules out `*.com`, and any name without a dot, which rules out `localhost`.

The form that matches every host is `*`. It can appear only in an allow entry, and it has to be the sole host there:

```json
{
  "match": {"hosts": ["*"]},
  "action": {"type": "allow"}
}
```

A block entry can't use `*`. Before adding this entry, read "Allow all hosts" in the Claude Tag documentation.